# pypdfium2 and pdf-lib Compared

Two libraries receive detailed examples in the advanced reference of the pdf skill used by the research agent in Anthropic's claude-agent-sdk-demos repository. They differ in language, license and purpose.

| | pypdfium2 | pdf-lib |
|---|---|---|
| Language | Python | JavaScript |
| License | Apache/BSD | MIT |
| What it is | A binding for PDFium, Chromium's PDF library | A library that works in any JavaScript environment |
| Described strengths | Fast PDF rendering and image generation | Creating and modifying PDF documents |

The reference positions pypdfium2 as a PyMuPDF replacement. Its examples read existing documents, looping with `for i, page in enumerate(pdf):` and either rendering each page or calling `page.get_text()` on it.

The pdf-lib examples write documents. To change an existing file, the code reads its bytes from disk, loads them into a `PDFDocument`, reports the page count, appends a 600 by 400 page, draws text on it, and saves the result under a new name:

```javascript
import { PDFDocument } from 'pdf-lib';
import fs from 'fs';

async function manipulatePDF() {
    const existingPdfBytes = fs.readFileSync('input.pdf');
    const pdfDoc = await PDFDocument.load(existingPdfBytes);

    const pageCount = pdfDoc.getPageCount();
    console.log(`Document has ${pageCount} pages`);

    const newPage = pdfDoc.addPage([600, 400]);
    newPage.drawText('Added by pdf-lib', { x: 100, y: 300, size: 16 });

    const pdfBytes = await pdfDoc.save();
    fs.writeFileSync('modified.pdf', pdfBytes);
}
```

Form filling is another area where the reference points to pdf-lib. It states that the library keeps form structure intact better than most alternatives, and it advises pre-validating the form fields before they are processed.